Watching an app change as Claude builds it, and choosing when to release it, are both part of the workflow described in Floot's Claude marketplace listing. A live preview keeps updating during Claude's work, and the user publishes the app once it looks right. Floot is the plugin that supplies this preview and hosts the websites and mobile apps built with it.